**I'm drafting a runbook for tightening our workspace's `allowed_inference_geos`. What should it say about Claude Managed Agents work that's already in flight?**

It should say that in-flight sessions are affected, not only future ones. An agent's `inference_geo` pin, set in its `model` object, names the geography that serves its model requests. Once the narrowed allowlist excludes that value, two things happen: new sessions can't be created from the agent, and sessions already running refuse further turns.

Pins are never grandfathered, because workspaces rely on them for compliance, so a pin that was valid when saved earns no exception. A running session's pin can't be changed mid-session, which means you can't repoint it at an allowed value. List the agents pinned to the value being removed before you make the change.